**Q: I'm building a preferences screen for a Windows app on the Zoom Video SDK, and I'd like users to be able to test their audio devices there too. What should I look at?**

Four settings helpers are relevant in the Zoom Video SDK for Windows, according to the API reference in the partner-built Zoom plugin (anthropics/knowledge-work-plugins). `IZoomVideoSDKAudioSettingHelper` covers audio settings, `IZoomVideoSDKVideoSettingHelper` covers video settings, and `IZoomVideoSDKShareSettingHelper` covers share settings. Audio device testing has its own class, `IZoomVideoSDKTestAudioDeviceHelper`. These are listed separately from the control helpers with similar names: `IZoomVideoSDKAudioHelper`, for example, provides audio controls rather than audio settings. The three settings classes spell `Setting` in the singular.